**Q: My understanding is that gene selection before scVI should take batch into account instead of pooling everything blindly. Correct?**

Yes, that matches the scRNA-seq integration reference in the scvi-tools skill of Anthropic's bio-research plugin. Before training scVI, it selects highly variable genes (HVGs) with batch considered, by passing `batch_key="batch"`. It keeps 2000 genes, uses the `seurat_v3` flavor, and computes on the raw counts stored in the `counts` layer. It then subsets the data object `adata` to the genes flagged in `adata.var["highly_variable"]`:

```python
sc.pp.highly_variable_genes(
    adata,
    n_top_genes=2000,
    flavor="seurat_v3",
    batch_key="batch",
    layer="counts"
)

adata = adata[:, adata.var["highly_variable"]].copy()
```

Here `sc` is scanpy, imported with `import scanpy as sc`.